Fatima, an operations analyst at a Claude Enterprise organization, keeps a log of who joined which access group and when. Her script currently writes down its own clock time, and she would rather record what the server says.

The Claude API's Add RBAC Group Member endpoint, which adds a User to an RBAC Group, gives her that. Anthropic's example of a successful HTTP 200 response is:

```json
{
  "created_at": "2024-10-30T23:58:27.427722Z",
  "email": "user@example.com",
  "rbac_group_id": "rbac_group_012rppKaSVsmTo6NqRDXQXNF",
  "type": "rbac_group_member",
  "user_id": "user_01WxYzAbCdEfGhJkMnPqRsTu"
}
```

She can take the timestamp from `created_at`, identify the person by `email` and `user_id`, and identify the group by `rbac_group_id`. The `type` field holds `"rbac_group_member"`. The endpoint is limited to Claude Enterprise organizations and cannot alter identity-provider groups (source type `"scim"`).